A graduate student studying multi-agent designs asks why a forecasting step would need a separate agent at all, when the main one could just read the sales history. The `forecasting` skill in the StockPilot workshop (Code with Claude 2026, W5) answers with context isolation. To spot seasonality and promo effects, the forecaster needs the full 90-day history in its context, which is about 90 rows for each SKU involved. Loading all of that into the main agent's context would crowd out the rest of the task. A subagent gets its own context window, does the analysis there, and hands back a small JSON result. The skill reserves this for Path B cases: horizons over 14 days, seasonal products, promos or visible trend breaks.